The Amass Connector is a life sciences intelligence connector listed in the Claude marketplace. It brings six kinds of biomedical material together in one place: publications, clinical trials, drugs, genes, regulatory approvals and patents. These records are cross-linked, so Claude reaches all of them through a single connector. Amass describes the product as "the biomedical intelligence layer for AI."